**Requirements specification: an internal console for Safety Case review**

Scope: a tool for teams that use Enterprise Frontier Safeguards (beta). It displays Safety Cases (Anthropic's requests to investigate messages), Safety Notices (Anthropic's messages about those cases or the organization) and Transcripts (readable copies of messages).

**R1. Notice feed.** The console takes its list of Safety Notices from the Safety Cases API. *Rationale:* Anthropic writes only some notices as files. The files at `review-notices/<id>.json`, named by their `rvn_` IDs, may be cached because Anthropic never modifies them.

**R2. Notice display.** A notice attaches to each case listed in `case_ids`. When that list is empty, the console shows the notice at organization level. The text area fits 2,000 characters, the maximum length of `message`, a field that never quotes a Transcript.

**R3. Sender panel.** For each Transcript the console shows `id`, `request_time`, `source`, `schema_version`, `organization_uuid`, `workspace_uuid` and the `user_id` in the `metadata` within `request`. Workspaces are matched on UUID, since `workspace_uuid` isn't the `wrkspc_` ID, and `null` is displayed as "no workspace named". A message from a Claude Managed Agents session carries a `sesn_...` session ID in `user_id`, and the label reflects that.

**R4. Response output.** The console rejects any response file that has a byte order mark. *Rationale:* Windows PowerShell 5.1 adds one, and Anthropic regards the resulting invalid file as no response.

**R5. Bucket change gate.** The console lists each workspace's open cases and flags a planned change or removal of its safety data bucket or Case bucket until those cases have been answered and have closed. *Rationale:* if the bucket changes first, Anthropic might not read the response file.